**Do I need to update my SDK before working with the EFS eligibility list?**

*We're a platform rolling out Enterprise Frontier Safeguards to our customers. Our Claude client SDK was pinned a while ago and still works for everything else. Can I leave it alone?*

Update it. When you offer Enterprise Frontier Safeguards (EFS) to your customers, use the latest version of the client SDK, or the latest `ant` CLI if you work from the command line. Anthropic's samples for downloading the eligibility list and for marking a customer as eligible both need the latest version.

This check also comes first when you troubleshoot EFS as a platform. Before you chase an error on a list download or on a request that marks a customer, confirm that your SDK or CLI is current.